Claude for Word, the add-in that brings Claude into Microsoft Word for Pro, Max, Team, and Enterprise plans, does not support legacy `.doc` files. A document in that older format must be saved as `.docx` first. The format requirement stands alongside the version requirements, so a `.doc` file is unsupported even when it is opened in a Word build that the add-in runs on.